# A pairing conversation: "my loop says the agent is done"

Two engineers look at a shell loop that reads Managed Agents events from `ant beta:sessions:events stream`, a beta command of the Anthropic CLI.

**Dana:** The script returned to the prompt, but the agent never ran the tool.

**Ravi:** Show me the branch that exits.

**Dana:** Here it is: `session.status_idle|session.status_terminated) break ;;`

**Ravi:** That stops on the very first idle status. Idle doesn't always mean finished. When the event has `stop_reason.type: requires_action`, the session is waiting on you, for example because a call is paused for approval.

**Dana:** How do I answer it?

**Ravi:** Run `ant beta:sessions connect` with the session ID. It attaches your terminal to the session and lets you allow or deny the call.

**Dana:** I could restart the stream afterwards to see what I missed.

**Ravi:** A new stream won't replay it. It only carries events emitted after it opens. That is also why your script opens the stream, runs `sleep 1` and then sends the kickoff. The command is silent when it connects, and an event sent too early can be missed.

**Dana:** I also planned to break on `session.error`.

**Ravi:** Leave that branch without a `break`, since the session may retry. Print the message with `jq -r '.err // "unknown"'`, where `err` is the field your transform fills from `error.message`, and keep reading.

**Dana:** Eventually this runs inside our product and handles custom tools.

**Ravi:** Then move it to the SDK. The shell loop suits exploration and demos. Application code that reacts to `agent.tool_use` or `agent.custom_tool_use`, reconnects after a drop, or dedups against `events.list` belongs in the SDK.